`COMPOSE_FILE` and `COMPOSE_PROJECT_NAME` are part of preparing a terminal for Compose commands in self-hosted Claude Managed Agents. A stack with extra Compose files lists all of them in `COMPOSE_FILE`, including `docker-compose.yml` and any `docker-compose.override.yml`. A stack with a custom project name exports it as `COMPOSE_PROJECT_NAME`. Three other variables are cleared, since Compose would otherwise hand their values to the server, which uses them for model calls:

```bash
unset ANTHROPIC_BASE_URL ANTHROPIC_API_KEY ANTHROPIC_AUTH_TOKEN
export COMPOSE_FILE=docker-compose.yml:docker-compose.egress.yml
```